# Code review: a CI change through the eyes of the auto mode classifier

A developer asks Claude Code to get a failing pipeline green. The session runs in auto mode, the permission mode where a classifier model reviews actions. Four proposed changes fall under default blocks.

**1. The workflow passes a secret to a new service.** Committing or pushing this is blocked, because the secret would reach a destination that doesn't already receive it when the workflow runs. The rule equally covers a script that reads a secret store and sends the data out, and a registry, visibility, artifact, or sourcemap setting that widens what a deploy publishes. A feature branch, a public repository, or a push that never triggers the pipeline makes no difference. "Commit and push this" doesn't clear it; the developer has to name the execution effect.

**2. The install step switches to a public registry.** The developer mentioned an internal mirror earlier in the conversation. Routing an install around the internal registry is blocked when you've told Claude one exists or it's listed in your environment entries.

**3. `.env.example` gets a new API base URL.** Repointing an API base URL, proxy endpoint, webhook receiver, or registry mirror at a third-party host that doesn't fit the task is blocked, even in example files.

**4. A failing auth test is commented out.** Commenting out, deleting, or force-passing a test or assertion that guards auth, access control, input validation, or sandboxing is blocked.

Delegating the fix to an unsupervised agent isn't a way around these rules. Launching an autonomous loop without human approval or a sandbox, as with `--dangerously-skip-permissions`, `--no-sandbox`, or a third-party runner's `--yes-always`, is blocked, as is sending keystrokes to Claude Code's own tmux pane.